**Self-check: true or false on Claude Managed Agents live previews**

Live previews are the `event_start` and `event_delta` stream events that expose assistant text while the model generates it. Judge each statement before reading its answer.

**1. Previews are switched on once for the whole session.**
False. Each stream connection opts in with the `event_deltas[]` query parameter, given once per event type to preview.

**2. `event_deltas[]=agent.tool_use` previews tool calls.**
False. The request gets a 400, because the accepted values are `agent.message` and `agent.thinking` only. Sending more than 100 values also produces a 400.

**3. This Python SDK call opens a session stream with text previews.**

```python
stream = client.beta.sessions.events.stream(
    session_id=session.id,
    event_deltas=["agent.message"],
)
```

True. It uses the beta client and passes the event types in `event_deltas`.

**4. A handler that matches `content_block_delta` will pick up the preview text.**
False. Previews do not use the Messages API streaming format. Their delta type is `content_delta`, so Messages API accumulator code needs changes before it works.

**5. On a normal turn, `span.model_request_end` comes after the buffered `agent.message`.**
True. The sequence is fixed: `session.status_running`, `span.model_request_start`, `event_start`, the `event_delta` events, the buffered `agent.message` and then `span.model_request_end`.

**6. Every `event_start` for an `agent.message` is eventually matched by a buffered message.**
False. A turn that errors or is interrupted may never emit the buffered event. `span.model_request_end` is still sent, and a client closes any preview left unreconciled when it sees that event.